A tour guide subscribed to Claude Pro through the App Store and does nearly everything on his phone. He keeps reaching his limit while drafting itineraries, wants to pay for more, and would like his balance to top itself up, but he can't find that last option in the app.

The feature for paying past the limit is usage credits, pay-as-you-go usage for the Pro, Max, and Ultra plans. People who bought their paid plan through one of the Claude mobile apps, on the App Store or the Play Store, can buy usage credits and set a spend limit in the app where in-app purchases are available. The automatic top-up is called auto-reload, which purchases credits when the balance falls below a threshold. Auto-reload is only available on the web, which is why the app doesn't offer it.